**Prompt caching needs an identical prefix**

Prompt caching on the Claude API pays off only while the prefix, the repeated start of the prompt, is exactly the same from call to call. A dynamic field at the top of the system prompt, like a timestamp or request ID, alters the prefix on each request, so it stops matching the cached copy. Place static content first, end it with an explicit cache breakpoint (a `cache_control` marker), and move varying values into the newest user turn. In Python:

```python
system = [{"type": "text", "text": static_prompt, "cache_control": {"type": "ephemeral"}}]
messages = [{"role": "user", "content": f"(request {request_id}) {question}"}]
```